# Questions when moving Claude for M365 from Claude accounts to Bedrock direct

**Does the network allowlist change?**
Yes. The Claude for M365 Office add-ins have one list for the Anthropic API (1P), used with Claude account sign-in and inference at `api.anthropic.com`. A second list covers third-party platforms (3P), where sign-in is through Microsoft Entra ID and inference goes to Amazon Bedrock, Vertex AI, Microsoft Foundry, or an LLM gateway. Bedrock direct follows the 3P list.

**Which AWS domains are new?**
There are two. At `sts.amazonaws.com`, AWS STS exchanges the Entra ID token for temporary Bedrock credentials. Inference then goes to `bedrock-runtime.<region>.amazonaws.com`, where `<region>` is the AWS region you configured. An organization that picks the LLM gateway path allows its gateway's URL for inference in place of these.

**Can `pivot.claude.ai` be blocked once inference moves to AWS?**
No. It hosts the add-in and is required in every configuration. Its duties narrow in 3P to the task pane UI, analytics, and telemetry. In 1P it also handles skill downloads, icon search through Microsoft's icon service, and the WebSocket relay for dictation audio.

**Do the Microsoft script domains stay?**
They do. `appsforoffice.microsoft.com` supplies the Office.js runtime script that all Office add-ins require. `ajax.aspnetcdn.com` supplies the Microsoft Ajax JavaScript Library and is a domain that Microsoft lists as required for Microsoft 365. Both are always needed under 1P and 3P alike.

**Is the Sentry domain mandatory?**
It is optional before and after the move. `o1158394.ingest.us.sentry.io` collects crash and error reports, and the only cost of blocking it is poorer diagnostics.